The hex codes `#f4a900`, `#c1666b`, `#d4b896` and `#4a403a` belong to one autumnal palette. In that order they are called Mustard Yellow, Terracotta, Warm Beige and Chocolate Brown. Together these four colors form the palette of Golden Hour, a theme in the theme-factory skill that Anthropic publishes in its anthropics/skills repository on GitHub.